Lena maintains a shared repository at a robotics company. She added a company-wide control to the project's Claude Code settings file, committed it, and found that nothing changed for anyone. Other keys in the same file work fine.

The likely cause is scope. Most Claude Code settings keys work in any scope, but a handful are managed-only. Claude Code reads these keys only from managed settings, the tier that administrators control, and they have no effect in user or project settings files. Some permission and plugin controls belong to this set.

Lena can check her key in the Scope column of the All settings index, which covers the full set. If it is managed-only, it has to move to a managed source. One option is server-managed settings, which an Owner or Primary Owner on a Team or Enterprise plan edits on claude.ai. The other is endpoint-managed settings deployed to devices.